Earlier in the day, a developer of a trivia-night question writer exported a server address and credentials in his terminal to run a quick test. Now he is about to use the same window to bring up self-hosted Claude Managed Agents with Docker Compose during a rollback.

Those leftover values matter. Compose passes `ANTHROPIC_BASE_URL`, `ANTHROPIC_API_KEY` and `ANTHROPIC_AUTH_TOKEN` from the terminal to the server, and the server uses them for its model calls. His test values would end up governing the deployment's calls.

The fix is one line, run in the terminal before the Compose commands:

```bash
unset ANTHROPIC_BASE_URL ANTHROPIC_API_KEY ANTHROPIC_AUTH_TOKEN
```

The same preparation applies when he redeploys the old release and again later when he runs `docker compose up --build -d` to put the idle cleanup limit back.